**How many times does a rate-limited cron trigger retry, and what's the backoff?**

It doesn't retry at all. When a scheduled deployment in Claude Managed Agents (beta, header `managed-agents-2026-04-01`) fires and session creation is rate-limited, the platform immediately writes a deployment run, the record of a trigger attempt, with error type `session_rate_limited_error`. The schedule then tries again at its next occurrence. For an hourly monitor that means the next hourly firing, and for a weekly scan it means the following week.

This applies to the trigger's attempt to create a session. Rate limits on API calls made inside a session that did start are a separate matter, and the session handles those itself.